In the Claude marketplace, a plugin marked Verified comes from a developer whose identity has been verified by Anthropic. One plugin at that tier, filed under the categories Product, APIs and Websites, offers analyst workflows for finding and tracking apps, reading user complaints and finding keyword opportunities. That plugin is AppFollow AI Toolkit.